**Bringing Claude agents under existing agent governance**

A security lead at a retail chain already manages his company's AI agents in Willow, where each one has an identity, permissioned tools and skills, and an audit trail. Several departments have started using Claude Enterprise, and that work doesn't appear in his view. He has been asking team managers for updates by email.

Willow's integration with the Claude Compliance API extends the same governance to Claude usage. With it, security teams can both see and control agent activity across the organization.

He can't switch the Compliance API on himself unless he is the Primary Owner, the only role in a Claude Enterprise organization that can enable it, from Organization settings > API. After that, "+Create key" under Keys produces an access key; an Owner's key covers only that Owner's organization. The Willow setup guide covers the connection.